**"I've restarted on a fresh machine" in Claude Tag**

This message appears in a Slack thread when Claude Tag recovers from a disconnect by moving to a new machine. Claude edits its earlier disconnect message so that it reads:

> I've restarted on a fresh machine. Uncommitted changes from before the restart may not have carried over, so I'll re-check my work before continuing. No need to mention me.

Your only step is to wait for Claude's next post in the thread. It reviews the work it did earlier and then carries on with the task.